A custom connector is the means by which the `build-mcp-server` skill, part of Anthropic's `mcp-server-dev` plugin, says to test a Model Context Protocol (MCP) server against real Claude. The developer adds the server URL as a custom connector at Settings → Connectors. For a local server, the skill says to use a Cloudflare tunnel. This is the first step once the server runs, and the skill links to https://claude.com/docs/connectors/building/testing for it.